**Why did anyone bother building a skill just for AI policies? Doesn't every firm have one by now?**

According to the policy-starter skill in Anthropic's claude-for-legal repository, many don't. Its stated purpose is that a lot of firms and in-house teams have no written AI usage policy yet.

It names a second group too: teams running on a 2024-vintage policy that doesn't mention the state AI laws, the EU AI Act implementing acts, the 2025 COPPA amendments, or what the team actually ended up doing with Copilot and Claude for Work. For both groups, the skill, part of the ai-governance-legal plugin, produces a draft policy to bring to a decision-maker.